**Q: From raw timings to a verdict: how do I record and compare speed across configs in a Claude app eval?**

A: Start with the wait you settled on, and put each task's value for that wait in its row's `latency_s`. For time to finish, that is the whole task's seconds. For a first-token metric, it is the first call's value.

Next, compare configurations at the percentile you chose, and compute it yourself from the rows in `results.jsonl`. The hill-climb report won't supply it, because its latency column shows only a mean. Keep in mind that the runner scaffold's `latency_s` leaves out retry waits and failed attempts, so record those separately when retries may be part of the slow tail.